A lab manager named Sofia wrote a small script to publish weekly equipment notes as new Confluence Cloud pages. She has the right space number, yet `POST /api/v2/pages` rejects the request with a `400`. Her script sends the number this way:

```json
{"spaceId": 123}
```

The missing quotation marks are the problem. Confluence Cloud's v2 IDs are numeric strings, and the confluence-api skill's endpoint reference in Anthropic's claude-tag-plugins repository warns that v2 body fields such as `spaceId` and `parentId` must be strings, not JSON numbers. It cites exactly that unquoted form as a `400`. The corrected field is:

```json
{"spaceId": "123"}
```

Sofia applies the same change to `parentId`, the ID of the page her notes are filed under, so that both identifiers are serialized as strings before the request goes out.